An empty message box has stalled Akiko, a property manager who just opened Claude for the first time. She does not know what she can reasonably ask for, how to word a request, or how to bring in the maintenance logs she keeps.

Claude Academy's "Getting started with Claude" answers those three questions directly. It covers what Claude can do, which tells Akiko what kinds of requests make sense. It explains how to write a first prompt, meaning the message she types to Claude. It also shows how to set up a task with one's own files and tools, the step she needs for working with her logs. "Getting started with Claude" appears under "Start here" on the Claude page of Claude Academy.